**I've been parsing the error body from `POST /v1/oauth/token` hoping it names the claim that Anthropic rejected. Am I looking in the wrong place?**

Yes. When a Workload Identity Federation exchange fails with `401` and `authentication_error`, the response is opaque and its message is simply `Authentication failed`. The deny reason appears in the Claude Console, on the authentication history page at `platform.claude.com/keys/workload-identity?tab=history`.

Read the reason there first, then compare the identity token's claims with your federation rule, which is the set of claims that Anthropic requires before it issues a Claude API access token. For Google Cloud workloads, the most common Google-side cause is a token without the `email` claim, which you fix by requesting the token with `format=full`.